Halfway through swapping certificates, a satellite imagery startup learns that one of the servers linking Claude to its scene archive must be retired. The engineer plans to jot down whatever fingerprint each machine prints and move on.

For a Claude Enterprise MCP tunnel, that plain record of certificate authority (CA) fingerprints can miss a CA that is still in use. Some installs need more:

- **An added host** (a Docker Compose host using a first host's certificate): record each fingerprint of that first host.
- **An install partway through a CA replacement:** record the old CA's fingerprint from your records, plus any new one that the command prints.
- **A CA that is still served** after a return to the old CA, or by an install that prints nothing: record it as well.

An omission matters, because revoking a CA makes requests fail immediately on any install still using it.